An application that downloads the content of a Skill version calls `GET /v1/skills/{skill_id}/versions/{version}/content`, and that call is unavailable to anyone using Claude on Microsoft Foundry. The type of deployment matters as well, since Skills on Foundry require one hosted on Anthropic. These are the Foundry restrictions on Agent Skills, otherwise a stable way to give Claude folders of instructions, scripts, and resources.